`.budget(...)` belongs on `SessionCreateParams` before those parameters reach `client.beta().sessions().create(params)` in the Anthropic Rust SDK. It takes `BetaManagedAgentsBudget::limit(cap)`, where `cap` is a `BetaMonetaryAmount` whose amount is in cents. Timing matters because a Claude Managed Agents (beta) session can't be given a budget after it is created.

```rust
let cap = BetaMonetaryAmount::builder().amount("500").currency(BetaCurrency::Usd).build(); // $5
let params = SessionCreateParams::builder()
    .agent(&agent_id)
    .environment_id(&environment_id)
    .build()
    .budget(BetaManagedAgentsBudget::limit(cap));
let session = client.beta().sessions().create(params).await?;
```